**Matching a reading goal to a browser use member**

Structure, a specific element, or prose: Claude's browser use tool (`browser_toolset_20260801`) covers each of these reading goals with a separate member tool, all executed by your application. Learning how a page is built, with references for later clicks, calls for the accessibility tree from `read_page`. Locating the controls that fit a plain-language description is the job of `find`. Taking in a long article or a documentation page needs visible plain text with the main article content prioritized, and `get_page_text` supplies that. Because pages can hold manipulative text, none of this output should be trusted.